Automated pull request review is useful only when the feedback it posts is real and actionable. One approach combines two ideas: several specialized agents examine the same changes at once, each independently and from its own angle, and every finding receives a confidence score so that false positives can be dropped. Anthropic's Code Review Plugin works this way, and it lives in the `plugins/code-review` folder of the claude-plugins-official repository on GitHub.